At 00:00 UTC, three Zoom API counters reset: 100 meeting or webinar creates and updates a day for each user, 3 additions a day for each registrant, and 10 status updates a day for each registrant. They are tracked apart from the rate limits that apply to the whole account. The Zoom plugin in Anthropic's knowledge-work-plugins repository calls them per-user daily limits in its "Rate Limiting Strategy" page.